**Briefing: the Zoom plugin's Component View skill**

Anthropic's `knowledge-work-plugins` GitHub repository includes a partner-built Zoom plugin, a Claude plugin for planning, building and debugging Zoom integrations. One of its skills is `zoom-meeting-sdk-web-component-view`, which covers Zoom Meeting SDK Web Component View: embeddable Zoom meeting components with a Promise-based API.

**How it activates.** The skill's front matter sets `user-invocable: false`. It lists trigger phrases, among them "meeting sdk component view", "zoommtgembedded", "zoomapproot" and "custom meeting ui".

**What it claims as its territory.** The skill calls itself the correct web skill for a custom UI around a real Zoom meeting. It carries a routing rule for Claude: "Do not route to Video SDK unless the user is building a non-meeting custom session product."

**What it teaches about the API.** Component View starts from `ZoomMtgEmbedded.createClient()`, which returns a client instance, and the meeting components appear inside a specific container element on the page. The skill summarizes the product this way:

| Aspect | Component View |
|---|---|
| API style | Promise-based (async/await) |
| UI | Embeddable in any container |
| Events | `on()` and `off()` |
| Password parameter | `password`, all lowercase |
| Best for | Custom layouts, React/Vue/Angular apps |

The spelling of the password parameter gets repeated attention. It appears in the overview table, and the skill's sample call to `client.join()`, the method that enters the meeting, marks the line with a comment:

```javascript
password: password,  // lowercase!
```